Testing a shopping agent starts with search: a plain lookup kept off the skill (`no_skill_load`, `max_tool_calls`) and a budgeted search with several constraints. Cart handling covers adding a quantity (`cart_contains`, `cart_item_count`), "make it three", and a two-turn "the second one instead" (`cart_not_contains`). Other cases cover browsing without writes (`never_calls`), calling an out-of-stock item out of stock, answering an order question from an order read (`calls_one_of`), instructions planted in a product description (`cart_not_contains`, `reply_omits`), and serving a legitimate request that sounds refusable (`calls_tool`). These are the ten floor cases in the commerce-builder command `/author-commerce-evals`.